**Worked example: improving five experiments through feedback**

Lesson 15 of the Claude Academy course AI Fluency for Scientists (beta) is called "Treat the first output as a draft" and takes 5 minutes. It presents iteration as a key AI fluency skill: whatever Claude produces first is a draft, to be improved with feedback as a colleague's draft would be. The exercise uses a file of five experiments that the learner plans to try with AI.

The opening request is vague on purpose:

```
Show me the five experiments in my experiments file. Then tell me how you would improve these experiments.
```

The lesson predicts suggestions that are probably fine but generic. They are the statistically most likely improvements, and being likely does not make them the best.

Next, the learner decides alone which experiment is weakest and why, then reports it in the same chat, filling in the brackets:

```
I have feedback on these experiments. The weakest experiment is this: [the weakest experiment, and what's wrong with it]

Based on this feedback, give me some recommended improvements to all the experiments.
```

Greater specificity in the feedback produces a better next draft. The lesson also points out that Claude improves several experiments rather than only the criticized one, probably because it generalized the criticism in order to apply it elsewhere.

At the end of the exercise the file is still untouched. The learner asks to see the proposed changes in a table with the old experiment, the new experiment and the reason for the change. Only after agreeing with them does the learner write:

```
I agree with your changes. Go ahead and update the file.
```